**Q: If I run Claude Code inside a container or VM, does my code stay local and never go to the model?**

No. Isolating Claude Code does not change what is sent to the model. Your prompts and the files Claude reads are transmitted to the Anthropic API, or to the provider you have configured, with or without a sandbox. That holds for the sandboxed Bash tool, the sandbox runtime, containers, and virtual machines alike.

Isolation addresses a different problem. It limits which files a session can change and what the session can reach on the network. A file that Claude reads inside a container is transmitted just as it would be if Claude Code ran directly on the host.